**HTTP 400 on a Claude API file upload**

Status 400 alone does not say which problem stopped a file upload to the Claude API, because five method-specific codes share it. Client code tells them apart by reading `error.details.error_code`, which may hold `storage_quota_exceeded`, `organization_on_hold`, `cmek_key_disabled`, `cmek_key_network_blocked` or `claude_code_key_creator_not_member`. These five are the codes listed for the beta Upload File method at `POST /v1/files`, in addition to the general HTTP errors.